Homebrew offers macOS users a way to get terminal access to the Claude API that does not involve the curl install script. The process has two steps. First comes the install from Anthropic's tap:

```bash
brew install anthropics/tap/ant
```

Second comes a check that the installation worked:

```bash
ant --version
```

The tool that these commands install and verify is the `ant` CLI.